A backend developer at a logistics company is about to route thousands of shipment notes through Claude for summarizing. Before wiring it up, she asks a plain question in the team chat: will the text we send, and the summaries that come back, end up teaching some future model?

For the Anthropic API the default answer is no. The API is one of Anthropic's commercial products, a group that also includes Claude for Work and Claude Gov, and by default Anthropic does not use inputs or outputs from these products to train its models. Both directions are covered: the notes she submits and the text Claude returns.

The default has an exception. If a user explicitly reports feedback or bugs to Anthropic, for example through the thumbs up/down feedback button, or otherwise chooses to allow Anthropic to use their data, Anthropic may use those chats and coding sessions for training.